Getting more than 128K output tokens from Claude Sonnet 5 takes two things together: the Message Batches API in place of a synchronous Messages API call, and a beta header. With both, the ceiling is 300k output tokens. The header is `output-300k-2026-03-24`. Among Sonnet models it also applies to Claude Sonnet 5.5 and Claude Sonnet 4.6; among Opus models, to Claude Opus 5.5, 5, 4.8, 4.7 and 4.6; and it covers Claude Haiku 5.5 too.